# Code review: a headless Claude Code job on Amazon Bedrock, after 2.1.335

The job below runs Claude Code headlessly with `-p` on a fresh machine, using Amazon Bedrock with `ANTHROPIC_SMALL_FAST_MODEL_AWS_REGION` set. The comments apply the release of December 3, 2026.

```sh
claude -p "Read report.pdf and summarize it with our plugin"
./collect-pdf-pages.sh
```

**Line 1, plugin dependency.** This is a first start. Version 2.1.335 changed plugins fetched during a headless first start (`-p` or the Agent SDK) so that they may not load until a later start or an SDK reload. The prompt should not assume the plugin is present on this run.

**Line 2, timing.** The team's script collects the Read tool's PDF page images after Claude Code has exited, which is too late. Since 2.1.335, hooks and scripts should read those images while the call and the `PostToolUse` hooks it waits for are running. Move the work into such a hook.

**Region.** Check which model the job uses as its main model. If it is the small fast model under another spelling, Bedrock and Mantle requests were changed to use the main AWS region and not `ANTHROPIC_SMALL_FAST_MODEL_AWS_REGION`.

**Follow-up.** The release added `/claude-api harness-audit`, which finds agent harness code written for older models (loop limits, sub-agents, context management, injected reminders, session-start code) and proposes fixes as a diff. For prompts, `/claude-api prompt-audit` was improved to flag broad ask-first rules, always-delegate instructions and "treat earlier answers as done" lines, while keeping stop-early guidance the model needs.